Token usage is the concern behind one design choice in Claude's Skills feature. A skill, meaning a package of instructions, code and resources for a specific task, is brought in only at the point where it is needed. Anthropic's Claude Skills Cookbook says that this on-demand loading optimizes token usage, and it refers to the design as a Progressive Disclosure Architecture.